The base URL of a copied Claude API client in Python SDK v2 depends on where it came from. One that was passed explicitly in code survives a credential change. One that arrived through the previous credential's config or profile is dropped along with that credential's headers, and the new credential's values are used. This follows from how `copy()` and `with_options()` treat a credential argument: it fully replaces the existing one, regardless of either one's kind.